Since a food-truck menu planner gained long-term notes on best-selling dishes, its jobs fail outright. The developer's Go code starts the worker for each job, passing along only some of the job's fields. She expected that, at worst, the agent would run without its notes.

Claude Managed Agents (beta) does not fall back that way in self-hosted sandboxes. While memory support is enabled on the worker, a work item that arrives with no `secret` (`Secret` in Go and C#) fails if its session has memory stores attached.

The fix is to forward the work item's secret to the worker, which is required whenever the developer's own code launches it. Switching memory support off is not a substitute: a disabled worker skips downloading and syncing, so the session would lack stores that its system prompt still describes.